You are on the first host of a Docker Compose MCP tunnel install in Claude Enterprise, setup has added a new certificate authority (CA), and you want to start using it. First confirm that the two files in `data/` belong together, meaning that the stored CA signed the stored server certificate. If they don't, the switch stops and no CA is revoked. The OpenSSL 3 command below, run from the deployment directory, must print `OK`. On a research preview tunnel, the minimum release is 3.0.0.

```bash
sudo openssl verify -no-CApath -no-CAstore -CAfile data/ca.crt data/tls.crt
```